**Finding the type names for search, fetch, advisor and tool search**

For web search in the Claude beta Messages API, one available type is `BetaWebSearchTool20260318`, and for web fetch there is `BetaWebFetchTool20260318`. The advisor tool is typed as `BetaAdvisorTool20260301`. Tool search comes in two variants, `BetaToolSearchToolBM25_20251119` (note the underscore before its digits) and `BetaToolSearchToolRegex20251119`. All five are object types that sit inside a single union of tool definitions, which the API reference calls `BetaToolUnion`.